**Which fields should I log when a Claude Admin API call for project tags fails?**

Errors from the project tags endpoints (beta) use the standard error shape, so log `error.type`, `error.message` and `request_id`. The top-level `type` is `error`. Add `error.details.error_code` when it's present:

```json
{
  "type": "error",
  "error": {
    "type": "invalid_request_error",
    "message": "tags: every key must name a tag key defined in claude.ai's settings",
    "details": {
      "error_code": "unknown_tag_key"
    }
  },
  "request_id": "req_018EeWyXxfu5pfWkrYcMdjWG"
}
```

Many `400` and `403` errors carry that code, and it tells you what went wrong. Most other errors, including `404` errors, come without a `details` object, and some `400` and `403` errors have no code either. Have your logger check that `details` exists before it reads `error_code`.